The Agent Skills specification is an open standard published at agentskills.io. Following its guidelines when creating a custom Claude skill lets that skill work across platforms that adopt the standard, and Anthropic recommends reviewing it as a best practice. A skill is a directory containing at minimum a skill.md file, which gives Claude specialized knowledge or a workflow to follow.